# Questions developers ask after editing a Managed Agents team

These answers apply to the `multiagent` field of Claude Managed Agents (beta), where a coordinator agent delegates to a roster of other agents.

**I switched my agent from `coordinator` to `multiagent_20261001`. Why does yesterday's session act the same as before?**
A type change made with `agents.update()` leaves existing sessions alone. They hold on to the `multiagent` block they already had, so test the new configuration in a fresh session.

**The agent saved without complaint, yet `sessions.create()` returns a 400. What could differ?**
Look for a `model` override on the session. Inference geography pins (`model.inference_geo`) are validated when the agent is saved and again when a session-create override changes any pin. If the coordinator and its roster members end up with different pins, the result is a 400 validation error.

**My old `coordinator` agent listed nothing but an advisor. Does it need subagents now?**
No. That agent does its own work and only consults the advisor model mid-turn. Enable the `advisor` member and switch off both kinds of delegation:

```python
multiagent = {
    "type": "multiagent_20261001",
    "advisor": {"type": "enabled", "model": ADVISOR_MODEL},
    "subagents": {"type": "disabled"},
    "workflows": {"type": "disabled"},
}
```

Advisor models and this type are both unavailable on Amazon Bedrock.

**My job has 300 items. Will the roster process them all together?**
A session holds 25 child threads at once, so a roster would go through the items in batches. A dynamic workflow run, a program the agent writes and the server executes in the background, completes a job larger than the roster's capacity without batching. Each agent in the run consumes tokens, so give the session a budget.